**`CLAUDE_ENV_FILE` and drive-letter rules on Windows**

`CLAUDE_ENV_FILE` and SessionStart hook environment files began to apply on Windows in Claude Code 2.1.111, released April 16, 2026; before that version they were a no-op there. The release also corrected Windows permission rules that contain drive-letter paths. Such rules became correctly root-anchored, and two paths whose only difference was the case of the drive letter were recognized as the same path.